**Finding the current version of a memory**

No flag on a memory version says that it is the latest. To pick out the version holding a memory's current content, compare each version's ID with the `memver_...` value recorded on the memory itself; the match is the current one. In the Anthropic Terraform provider, that value is the `memory_version_id` field returned for each memory by the `anthropic_beta_bedrock_memories` data source.